Deduplicating by `id` drops revisions when collecting artifacts (versioned documents such as code or Markdown) from a Claude Enterprise chat in the Compliance API. A document edited over several assistant turns repeats the same `id` each time. Keying on the per-revision value keeps every one, as in this Python snippet over a parsed Get chat messages response:

```python
revisions = {}
for message in chat["chat_messages"]:
    for artifact in message.get("artifacts") or []:
        revisions[artifact["version_id"]] = artifact
```

That key, `version_id`, is new for each revision and is also the value used to download artifact content.